Anneke, an epidemiologist, swings between extremes when she writes to Claude. Some days she types a single line, and other days she pastes three paragraphs of project history. She wants a rule for how much background to include.

The Claude Academy course AI Fluency for Scientists (beta) gives a general one: provide the least amount of context Claude needs to perform the task well. Context is everything Claude reads before replying, including the message, the conversation and attachments. The amount should be enough for Claude to judge what is relevant to the work, but not so much that it biases the answer.

For Anneke, that means keeping the details that let Claude judge relevance and cutting the rest. Finding the right amount requires judgment, a skill she will improve over time.